**Decision guide: when systems overlap or disagree in the estate-and-tax-brief skill**

In Anthropic's Claude for Financial Advisors plugin, the estate-and-tax-brief skill often finds more than one system holding data on a household. Whether Claude should ask the advisor, read everything or discard figures depends on the situation.

**Are the systems custodian, portfolio or alts platforms?** Then there is nothing to ask. Step 4 is a defined route: Claude reads every such platform whose tools it found and cross-checks their account titling. If two of them contradict each other, that is Step 4's blocking conflict.

**Are they two CRMs, or two systems for any other read?** Then the Ask-Once, Then Route Convention applies. Claude identifies the household in one of them with a name search only, asks the advisor once which system is the book of record (the one to trust for this household), and dispatches the read to that system alone. The CRM the advisor picks is the one that Step 8, the skill's CRM write step, uses. Reads that don't overlap are not delayed and go out in the first message.

**Did the advisor mention something new while gathering was under way?** The trust question is not limited to the start. A CRM note or an outside document raised mid-gathering is asked about in the same way before Claude merges it in.

**Were two systems pulled anyway, and do their figures for the same household differ by orders of magnitude?** The Magnitude-Conflict Convention takes over. Claude names the conflict and leaves the outlier's figures out of every table and total. It does not quote those figures as evidence.